A release manager at an insurance company is drawing up next year's calendar for a mobile app that embeds Zoom Contact Center. He wants to know when an older SDK build might fall below what Zoom accepts.

According to the Contact Center runbook in the Zoom plugin of Anthropic's knowledge-work-plugins repository, Zoom enforces minimum SDK versions quarterly, on the first weekend of February, May, August and November. He marks those four weekends and plans SDK checks ahead of them.

The runbook pairs this schedule with a habit for every release: re-check the docs and the changelog before shipping, because naming and signatures can drift. It also tells developers to watch deprecations, citing the iOS callback `onService:error:detail:`, which is deprecated in favor of `onService:error:detail:description:`. The manager adds the docs and changelog review to his pre-release steps.